**Skills as on-demand reference material**

Skills are markdown files that give a Claude Agent SDK agent reference material it loads when relevant. The agent receives skill descriptions at startup and pulls in the full content later, as needed. Two settings configure them: `settingSources` discovers skills on the filesystem at `.claude/skills/<name>/SKILL.md`, and the `skills` option controls which ones the main agent can invoke. In Python:

```python
options = ClaudeAgentOptions(
    setting_sources=["user", "project"],
    skills="all",
)
```